**Adding usage tracking to an existing event loop (Claude Managed Agents)**

An application that already reads a session's event stream in Claude Managed Agents, Anthropic's hosted agent service, can track usage by adding one more branch to its loop. Usage is delivered on events of a single type, and the branch should match that type and record what it finds. The event to match is `span.model_request_end`.